**Pre-launch checklist: settings that are hard to correct later in Claude Managed Agents**

Some choices in Claude Managed Agents (beta) cannot be fixed on an existing session, and one can lock an organization out. Verify these items before going live.

**Session budgets (a cap on spend per session)**

- [ ] Every code path that creates a session sets a budget in that step. There is no way to attach one to a session that started without it.
- [ ] `max_list_cost.amount` is a string holding whole US cents. `"125"` is $1.25 USD, so a reviewer who reads it as 125 dollars is off by a factor of one hundred.
- [ ] Operators know that removing a session's cap is final for that session: a new cap cannot be set afterward.

**IP allowlisting (beta; for Managed Agents, first-party Claude API only)**

- [ ] Everyone understands that the allowlist binds the entire organization, and that an address missing from it is shut out of the covered endpoints and the Claude Console.
- [ ] The inventory includes public IPv4 and IPv6 addresses or ranges for every network the organization's traffic leaves from.
- [ ] Home and mobile connections are flagged, since their addresses can change without notice.
- [ ] Servers that return tool results or approvals are listed. Without them, sessions waiting on those replies remain paused.
- [ ] Self-hosted sandbox workers and the sandboxes they launch are listed. Without them, sessions can sit in the queue or stop making progress.
- [ ] The people and scripts responsible for stopping agents are listed. If their addresses are absent, they cannot interrupt a session and it continues to run.
- [ ] An organization admin adds all of the addresses first and saves the allowlist only after that.